**The `tool_choice` parameter**

`tool_choice` is a parameter for tool use with Claude that controls how Claude selects tools. It supports forced selection, where the developer imposes the choice, and auto selection, where the choice is left to Claude. The Claude Cookbook demonstrates the parameter in its "Tool choice" recipe, written by Alex Albert, dated May 2024 and filed under Tools.